**A channel vanished from Claude Tag overnight. Read-only mode was on the whole time, so how could it have been removed?**

Read-only mode, part of the beta Claude Tag API for Claude Enterprise organizations, leaves people two ways to do that by hand.

The first is deleting the channel in Slack. That action is allowed, and it also removes the channel from Claude Tag.

The second is narrower. Removing a channel from Claude Tag is normally refused while the mode is on, even for an organization owner. The exception is a channel that has a setting that stops the API from removing it, which people can still remove manually. Start by checking whether the channel still exists in Slack.